Oyelaran is writing the sign-in screen of a Model Context Protocol (MCP) client for a manufacturing group. Employees should use their company login, and he is unsure what his client asks for and what it keeps afterward.

SEP-990, a Final MCP proposal created on 2025-06-04, begins its opt-in flow with a login through the enterprise identity provider (IdP):

1. The MCP client redirects the browser to the IdP.
2. The user logs in there.
3. The IdP returns an authorization code to the browser, which passes it to the client.
4. The client sends a token request with that code to the IdP.
5. The IdP responds with an ID Token.

The user is now logged in to the MCP client, and the client stores the ID Token for a later exchange at the IdP. SEP-990 excludes post-finalization changes, so Oyelaran should verify details in the current MCP specification.